Tax season will triple traffic for a receipt-sorting app on Claude Platform on AWS, so its lead developer needs more capacity.

She signs in to the Claude Console with the Admin role, opens `platform.claude.com/spending/rate-limits`, and clicks **Request higher limits**. After completing every field, she clicks **Send request**. Anthropic support reviews it and answers at the contact email she entered. The form handles requests for a higher tier too, and each organization can submit one request every 24 hours.

Three kinds of organization cannot use this form: those with HIPAA readiness enabled, a Zero Data Retention (ZDR) arrangement, or customer-managed encryption keys (CMEK) turned on. Holding the required IAM actions doesn't change that; they see **Contact sales**, or an error when sending. They give the same details to their Anthropic account representative or Anthropic support, and every other organization may choose that route as well.